Amara teaches an evening coding class and uses Claude Code on a Windows PC. The program file exists at `%USERPROFILE%\.local\bin\claude.exe`, but typing `claude` fails, and her PATH check showed the folder is missing. PATH is the list of directories a shell searches for programs. She wants a fix she applies once, not before every lesson.

Adding the install directory to her User PATH is permanent. In Windows PowerShell she runs two commands, the first reading the current value and the second saving it with the Claude Code folder appended:

```powershell
$currentPath = [Environment]::GetEnvironmentVariable('PATH', 'User')
[Environment]::SetEnvironmentVariable('PATH', ("$currentPath;$env:USERPROFILE\.local\bin" -replace ';+', ';').TrimStart(';'), 'User')
```

The change takes effect only after she restarts the terminal. In the new window she confirms that it worked:

```powershell
claude --version
```